**Workload Identity Federation as the setup path for MCP tunnels**

Workload Identity Federation is the mechanism behind programmatic access, the recommended one of two ways for a tunnel stack to authenticate during setup of MCP tunnels on Claude Platform (research preview). Your stack mints short-lived API tokens from your identity provider. Choose it when you have an OIDC identity provider, for example a Kubernetes cluster, cloud IAM, or SPIFFE. The alternative, manual credentials, is the choice when you have no such provider or when you are testing.